AWS credentials authenticate a request that adds a Workspace on Claude Platform on AWS. The curl options `--aws-sigv4` and `--user` produce the SigV4 signature, `x-amz-security-token` carries the session token, and `anthropic-workspace-id` carries the value of `$ANTHROPIC_AWS_WORKSPACE_ID`.

```bash
curl https://aws-external-anthropic.$AWS_REGION.api.aws/v1/organizations/workspaces \
  --aws-sigv4 "aws:amz:$AWS_REGION:aws-external-anthropic" \
  --user "$AWS_ACCESS_KEY_ID:$AWS_SECRET_ACCESS_KEY" \
  -H "x-amz-security-token: $AWS_SESSION_TOKEN" \
  -H "anthropic-workspace-id: $ANTHROPIC_AWS_WORKSPACE_ID" \
  -H 'Content-Type: application/json' \
  -H 'anthropic-version: 2026-10-21' \
  -d '{"name": "Workspace Name", "display_color": "#6C5BB9"}'
```

The Region appears in both the hostname and the signing string. This is the AWS form of the beta Create Workspace endpoint.